**Questions a Primary Owner asks before applying Claude's unified HIPAA configuration**

*Who can apply it?*
The Primary Owner of a Claude Enterprise organization, and nobody else. If Apply appears grayed out and points to Anthropic Support, the organization has no way to apply it on its own.

*Can it be tried on one team and rolled back?*
No. The setting covers the entire organization and is permanent. Certain settings switch off, and their earlier values do not come back automatically.

*Which products does the Business Associate Agreement (BAA) reach under it?*
Chat; Claude Code in the terminal and in Claude Desktop's Code tab (local mode); Cowork in Claude Desktop (local mode); unified Claude, the experience that joins chat and Cowork; Claude Code cloud sessions such as Claude Code on the web; cloud scheduled tasks; and Remote Control. Not every feature is included, and Cowork in the cloud is left out.

*Does applying it switch on the cloud features?*
It does not. Coverage for unified Claude, cloud sessions, cloud scheduled tasks, and Remote Control requires both the applied configuration and an Owner having that feature on.

*How disruptive is the move?*
Organizations already on the Claude Code and Cowork (local mode) configuration see the fewest changes: they keep their coverage, lose no usable feature, and have at most four kinds of settings turned off, only those currently on, which an Owner can re-enable in Organization settings. From chat only, many settings turn off and some features become unavailable. Without HIPAA enabled, expect those changes plus the limits of enabling HIPAA. With zero data retention (ZDR) for Claude Code, the account team helps replace ZDR before the chat-only changes apply.